**Q: Since we moved our assistant to a Claude 4.6 model, it reaches for tools constantly, even on simple questions. We didn't touch the prompt! What happened?**

The untouched prompt is a likely cause. Claude 4.6 models are more proactive than previous models, and they might overtrigger on instructions that those previous models needed. Look for anti-laziness prompting: lines added to push the model to be more thorough or to use tools more aggressively. An instruction such as "always check your tools before answering anything" may have been useful on an older model and can be too much for Claude 4.6.

The migration step is to reduce that guidance. Find the sentences that urge extra thoroughness or heavier tool use, and tone them down or cut them back.